The skill.md file is the core of every Claude skill. A skill is a directory, and this file is the minimum that the directory must contain. It has to start with YAML frontmatter, a metadata block that holds the two required fields, name and description. A skill can also contain additional metadata, instructions for Claude, reference files, executable scripts, or tools.